**How to add sample calls to a tool and keep them valid**

A JSON Schema tells Claude which inputs a tool accepts. The `input_examples` field on a Claude API tool definition goes further and demonstrates calls: which formats to use, when an optional parameter belongs in the call, and how nested inputs are laid out.

**Step 1: write the examples.** Put an array of input objects next to `name`, `description` and `input_schema`.

```json
{
  "name": "get_weather",
  "description": "Get the current weather for a location",
  "input_schema": {
    "type": "object",
    "properties": {"location": {"type": "string"}, "unit": {"type": "string", "enum": ["celsius", "fahrenheit"]}},
    "required": ["location"]
  },
  "input_examples": [{"location": "San Francisco, CA", "unit": "fahrenheit"}, {"location": "New York, NY"}]
}
```

Both objects include the required `location`. Only the first sets the optional `unit`, so Claude sees one call with it and one without.

**Step 2: send the request as usual.** No beta header is involved and no beta namespace either, because `input_examples` is an ordinary field of the `tools` entry.

**Step 3: check the examples in your own tests.** Validate every object against the tool's `input_schema` before shipping. An invalid example usually draws a 400 from the API, but that check has gaps. A schema that uses `pattern`, for instance, may not be checked, so a request that succeeds does not prove that the examples are valid.

**Step 4: count the cost.** Examples add to prompt tokens. Allow roughly 100 tokens for an object with a few flat values and roughly 200 for one containing nested objects. By that estimate, the two flat examples above add about 200 tokens.